`scope` and `aud_tenant` are the two optional fields of a `wag` credential, used for workload authorization grants in Claude Managed Agents (a request-only Claude API beta). `scope` lists the OAuth scopes to request, separated by spaces. The authorization server decides which to grant, and if the field is omitted it applies its default scope or refuses the request. `aud_tenant` identifies your account on that authorization server. Set it when the server requires one, typically because you have several accounts there.

```json
{
  "type": "wag",
  "mcp_server_url": "https://mcp.example.com/mcp",
  "scope": "tickets:read",
  "aud_tenant": "acme-prod"
}
```